# Design note: a token usage dashboard built on `anthropic.messages.create`

**Goal.** Chart the token usage of Claude Messages API requests from OpenTelemetry spans.

**Span to query.** `anthropic.messages.create` has the token usage attributes along with the request span attributes, such as `http.response.status_code`. It has two sources. The Anthropic SDK emits a `CLIENT` span for every Messages request, whether it streams or not, and that span also has the attributes common to every SDK span for a request. The Claude API emits a `SERVER` span for every `POST /v1/messages` request that it authenticates, one per request even when a fallback model serves it. Both can describe the same request, so each chart filters on one span kind.

**Series.** All four are integers that describe the span's own step.

| Series | Attribute |
| --- | --- |
| Input, with cache reads and writes included | `gen_ai.usage.input_tokens` |
| Output | `gen_ai.usage.output_tokens` |
| Written to the prompt cache | `gen_ai.usage.cache_write.input_tokens` |
| Read from the prompt cache | `gen_ai.usage.cache_read.input_tokens` |

**Choice of source.** The main chart uses API spans, because their counts remain when the application cancels a request. SDK spans repeat what the response reports, which for a failed or canceled request can be a smaller number or nothing.

**Known limit.** The chart is labeled as usage and not as billing. API span counts can include unbilled tokens: in some categories a refusal before any output isn't billed, while its span still records the tokens.